A client reading a routine clinic letter can learn from its last four lines who wrote it, in what capacity, under whose supervision, and how to reach the clinic. The student's name comes first, then "Law Student, Certified Legal Intern", then "Under the supervision of [Supervising Attorney]", and finally the clinic's name, phone and hours. This block is the generic sign-off in the templates of Anthropic's legal-clinic `client-letter` skill (anthropics/claude-for-legal), and it must be adapted to the local student practice rule before a letter is sent.